**Which activity types do I filter on to follow an invite from start to finish?**

*I'm building a report on organization invites from the Claude Compliance API. What should I be looking for in the activity feed?*

Five activity types in `GET /v1/compliance/activities` cover the life of an organization user invite:

- `org_user_invite_sent`: the invite went out.
- `org_user_invite_re_sent`: it was sent again.
- `org_user_invite_accepted`: it was accepted.
- `org_user_invite_rejected`: it was rejected.
- `org_user_invite_deleted`: it was deleted.

Pass the ones you need in the `activity_types[]` query parameter, which cannot be combined with `exclude_activity_types[]`. Results are paginated, and a page may contain fewer than `limit` activities even while `has_more` is `true`, so stop paging only when `has_more` is `false`.